A product designer turned developer is finishing a web workshop tool. He still has to add a drawing board, a broadcast mode and a real-time media feed, and he wants to adjust how much gets logged while he chases a bug.

Four feature clients in the Zoom Video SDK for Web cover this, each reached from the `VideoClient`. The Zoom plugin's "Singleton Hierarchy: Navigation Guide" lists them:

- `client.getWhiteboardClient()` offers `startWhiteboard(options?)` and `stopWhiteboard()`.
- `client.getBroadcastStreamingClient()` offers `startBroadcast()` and `stopBroadcast()`.
- `client.getRealTimeMediaStreamsClient()` offers `startRealTimeMediaStream()` and `stopRealTimeMediaStream()`.
- `client.getLoggerClient(options?)` offers `log(...)` and `setLogLevel(level)`.

The start and stop methods return `ExecutedResult`, while the two logger methods return `void`.

```js
client.getWhiteboardClient().startWhiteboard();
client.getBroadcastStreamingClient().startBroadcast();
client.getLoggerClient().setLogLevel(level);
```